# Worked example: Schwab as book of record, Addepar for performance and alts

Suppose an advisor runs `/pre-meeting` from Anthropic's Claude for Financial Advisors plugin for a quarterly review. The firm has connected Schwab as custodian and Addepar, which serves as both portfolio platform and alternative investment (alts) platform. Asked which system is the book of record for the figures both report, the advisor names Schwab.

Under the skill's instructions, a second Schwab read now carries those shared figures. The Addepar portfolio read shrinks to performance vs. benchmark, allocation vs. target and drift, and income and fees. It requests no balances, holdings, household total or alts fields, even for reconciling. Addepar's alts come through a separate dispatch, the held-away alts check.

That check finds positions, so the prep doc gets a single line cited to Addepar. The line shows the position count, Addepar's own total with its as-of dates if Addepar gave one, and upcoming capital calls as returned. Claude is not to add up rows to produce a total, and lockups and performance are left to `/alts-brief`, which the line points to. Since Addepar's drift already counts these alts, the line says "not in AUM above" where it would otherwise say "not in AUM/drift above".

Addepar's alts total differs from Schwab's totals. The skill says this is no conflict, because the two hold different assets, and the alts total stays in the doc.

Finally, Schwab's positions turn out to include alternative investments of their own. These aren't held away, and they can't be matched fund by fund, since the check returns a count or platform totals and no fund names. Claude is told to note them on the held-away alts line, cite both systems and never add Schwab's alternatives to the check's figures.